**Most of our `ant apply` runs change nothing. How do I avoid committing on those, and why would I need a rebase before pushing on the others?**

Test the lockfile first and leave early if it is unchanged:

```bash
git diff --quiet claude-lock.json && exit 0
git config user.name "github-actions[bot]"
git config user.email "github-actions[bot]@users.noreply.github.com"
git commit -am "Update claude-lock.json [skip ci]"
git pull --rebase
git push
```

The rebase is there because `main` can move while the apply is running, and a plain push would then be rejected.

These commands commit only a `claude-lock.json` that Git already tracks. That file is where `ant apply` stores the IDs of the Claude API resources it created. Run the first `ant apply` on your own machine and commit the lockfile before you turn on the GitHub Actions workflow.